Nadia writes software for a regional weather newsletter. Her MCP server on Cloudflare Workers calls a forecast service that requires a private key, and she needs a place to keep that key where her tools can still read it.

The `build-mcp-server` skill in Anthropic's mcp-server-dev plugin handles upstream API keys as secrets. An upstream API is the outside service that the server's tools call. Storing the key takes one command:

```bash
npx wrangler secret put UPSTREAM_API_KEY
```

The code then reads the value as `env.UPSTREAM_API_KEY` inside `init()`, the async method of the class that extends Cloudflare's `McpAgent` wrapper. That is the same method where tools are registered with `this.server.registerTool()`. The name given to `wrangler secret put`, here `UPSTREAM_API_KEY`, is the name that appears after `env.` in the code.